A caution notice on a custom Skill in claude.ai or Claude Cowork means the Skill passed its security scan with a warning and remains usable. A block means something else: either the scan failed or it hasn't finished. For failures, an organization owner or a member holding a custom role that manages **Libraries** can allow the Skill in some cases, though not all. These outcomes come from Skill content scanning, which a Claude Enterprise organization has to turn on.